An education question such as "What is an interval fund, and how do its repurchase windows work?" mentions no household. The same is true of asking which of an advisor's clients hold a fund, and of asking for a fund's redemption terms, meaning its redemption or repurchase frequency, notice period, any gate or limit, and next window with the notice deadline. Claude sends each of these three to CAIS's assistant CAISey in a thread of its own, without the identity request that asks CAISey to name a household. The rule comes from `ask-caisey.md` in the Claude for Financial Advisors plugin.